# Changes by area in Claude Code 2.1.290

These changes arrived with the update of October 5, 2026 and are grouped by where you would notice them.

| Area | What changed |
|---|---|
| Claude apps gateway | The oldest supported PostgreSQL version went from 14 to 11 |
| Gateway sign-in approval page | A Deny button was added |
| VS Code messages | Timestamps began showing by default |
| VS Code Manage plugins dialog | A marketplace's install or update command can be reviewed and run there |
| Agent results | An in-process teammate's `agent_id` became its agent ID |
| Background sessions waiting on `/loop` | They began staying up through updates and low memory |

Deny ends the pending sign-in, so a terminal waiting on it stops within seconds. Anyone who prefers VS Code without timestamps can switch off Claude Code: Show Message Timestamps.

The teammate change affects scripts and hooks. A teammate's `name@team` address stayed in `teammate_id`, and TeammateIdle hooks no longer fire from that teammate's subagents or forks.

For background sessions, the reason was that a restart or shutdown could silently lose a scheduled wakeup. A session whose scheduled task is gone is handled differently: it began moving to Completed after about 20 seconds, and it can be updated or shut down when idle.